"A colleague with perfect memory and infinite patience" is how Twilio's Michael Carpenter described Claude, rejecting the comparison to autocomplete. He had in mind cases of disagreement and correction: Claude listing three problems with an approach and backing them with codebase evidence, or spotting that an existence check was useless for an always-present property whose value was the thing to test. Carpenter named this pushback as one of the surprises of using Claude Code to build the Feature Factory.